# Where conversations with Claude in Slack are kept

A person may talk to Claude in two places: inside a Slack workspace and in claude.ai. Three rules describe what happens to the conversations held in Slack.

The first rule is separation. A conversation started with Claude in Slack does not show up in the claude.ai chat history, because each platform maintains a conversation history of its own.

The second rule concerns the workspace's settings. The retention policies of the Slack workspace apply to the messages in Slack, including when people are conversing with Claude there.

The third rule is deletion on disconnect. When a user disconnects, the account connection is removed and their Slack conversations with Claude are deleted within 30 days. The figure is a window within which deletion happens.

Disconnecting requires knowing which connection is meant, since there are two and each is removed separately. One is the Claude app in Slack, the app that a Slack admin installs in the workspace. Selecting **Disconnect** on that app's **Home** tab in Slack disconnects the user's Claude account from it. The other is the Slack connector, a Team and Enterprise feature that lets Claude in claude.ai search the workspace's channels, direct messages, and files. It is disconnected in claude.ai, by going to **Customize > Connectors**, finding **Slack**, and selecting **Disconnect**.